**Worked example: preparing a GCC High tenant for Claude for Microsoft 365**

A Microsoft 365 administrator at a Claude for Government agency is preparing Claude for Microsoft 365, the Office add-in that is in early access there. The tenant is in GCC High.

She begins with the devices. She confirms that Office is a build supported for the add-in in Excel, Word, and PowerPoint, and that it reaches the Claude for Government host over HTTPS (port 443) from every device. She also checks that users have the Microsoft 365 Apps versions and Exchange Online mailboxes in Microsoft's requirements for Centralized Deployment.

Next comes the manifest, the XML file that tells Office where to load the add-in from. The host serves it at the fixed path `/office/manifest-fedstart.xml`, and she appends the GCC High parameter:

```text
https://<claude-for-government-host>/office/manifest-fedstart.xml?officecdn=gcch
```

She opens the address in a browser, saves the file, and sees her host on the `SourceLocation` line. Had it not been there, or had she been unsure of the host, she would have contacted the Anthropic representative.

The parameter decides where the pane gets Microsoft's `office.js` library at startup, so her devices must reach `appsforoffice.gcch.cdn.office.net`. A DoD tenant adds `?officecdn=dod` and needs `appsforoffice.dod.cdn.office.net`. A GCC tenant can add `?officecdn=gcc`, which selects `appsforoffice.gcc.cdn.office.net`. With no parameter, the library comes from `appsforoffice.microsoft.com`.

She picks the cloud now because a later change is more work: the add-in has to be removed in the admin center, and a file downloaded with the new parameter has to be deployed.